**I was under the impression that the Claude Agent SDK allows only one fallback model. Is there a way to list several?**

Both TypeScript and Python accept either a single model or a comma-separated list of backups in the fallback option, which names what the session switches to when the primary is overloaded or unavailable. A list is written as one string:

```typescript
const options = {
  model: "claude-fable-5",
  fallbackModel: "claude-opus-5,claude-sonnet-5",
};
```

A single backup in Python looks like `ClaudeAgentOptions(model="claude-fable-5", fallback_model="claude-opus-5")`. Two limits apply. The fallback chain has a cap, so the list can't grow indefinitely. Also, in TypeScript a fallback equal to `model` throws an error at startup.